# Triage versus opinion: who does what under `fto-triage`

The `fto-triage` skill, in the ip-legal plugin of Anthropic's claude-for-legal repository, separates the first pass that Claude drafts from the work of a formal freedom-to-operate (FTO) opinion. The memo's opening disclaimer says that an opinion requires a comprehensive search, full claim construction and element-by-element infringement analysis by registered patent counsel.

| Topic | What the triage memo does | What it leaves to counsel |
|---|---|---|
| Overall result | Gives GREEN, YELLOW or RED with a one-sentence reason | Evaluation before anyone relies on it; "no obvious blocking patents" does not mean clear |
| Literal infringement | Quotes each independent claim of each selected patent exactly, marks every element yes/no/possibly with a basis, states a literal read | The full infringement analysis |
| Doctrine of equivalents | Flag only | Attorney construction where a read is plausible |
| Indirect or divided infringement | Flag only | Attorney analysis |
| Unresolved matters | Lists open questions plainly for every patent surfaced | Answers, through a real FTO study |

The last row covers questions like these, which the skill gives as examples:

- Is the patent enforceable, considering the named assignee, standing, inventorship defects and recorded assignments?
- Did the applicant's statements about a term in prosecution limit the claim?
- Was there an inter partes review (IPR) or reexamination, and what did the Patent Trial and Appeal Board (PTAB) say on scope or validity?
- Is a license already available through a standards pool, patent marking or an open patent non-assertion commitment?
- How has this assignee enforced its patents in practice?

The disclaimer also states the stakes: patent infringement is strict liability, and willful infringement triples damages.